"What do I actually get at the end?" asks Daniel, a freelance videographer. Some clients want a finished video posted, one agency finishes everything in its own editing software, and Daniel sometimes prefers to make the last cuts himself.

The Descript plugin for Claude, a video and podcast editor directed from Claude, offers a route for each case once the edit is done. Its Claude marketplace listing says the user can publish the video, export captions or a timeline for another editor, or open the project in the Descript editor to finish by hand. For the clients who want it posted, Daniel publishes. For the agency, he exports a timeline, or the captions, for use in their editor. When he wants manual control over the final cuts, he opens the project in the Descript editor.